`~~analytics` stands for the analytics / BI category in the finance plugin of Anthropic's knowledge-work-plugins GitHub repository. Like the plugin's other placeholders, it refers to whichever tool the user connects in its category. No server is included for it: CONNECTORS.md marks the entry with a dash and the words "no supported MCP servers yet". The products that the file lists as other options are Tableau, Looker and Power BI.